A strategy analyst at a drug company notices that lab results, trial records, factory data and sales figures sit in separate systems that rarely meet. She wants to know how a large peer framed the same problem before adopting AI.

Anthropic's customer case study "Speeding up new medicine discovery" describes the case of Bristol Myers Squibb (BMS), one of the world's largest pharmaceutical companies. Over decades, BMS amassed one of the deepest scientific archives in the industry, spanning research, clinical, manufacturing and commercial data. According to the case study, BMS wanted to connect its people, systems and institutional knowledge, so that data and expertise long trapped in disconnected systems could be unlocked. The aim covered its entire value chain, from early drug discovery through manufacturing quality and commercial operations.